A finance lead at a medical device startup is planning a budget and asks the company's lawyer two things about an invention they protected in the United States: when the protection ends, and what determines the government fees along the way. The lawyer tracks it with the `/ip-legal:portfolio` skill from the IP Counsel plugin in Anthropic's claude-for-legal repository. The US patent entry in that skill's register template includes a field for each question:

```yaml
expiration_date: "[YYYY-MM-DD]"   # 20 years from earliest non-provisional filing
entity_size: "large"              # large / small / micro (drives USPTO fees)
```

The `expiration_date` is set at 20 years from the earliest non-provisional filing. The `entity_size` is large, small or micro, and it matters to the budget because it drives USPTO fees. Dates computed in the register are reference only and need confirming with the USPTO before acting.